## `BetaFilePolicy` and `betaCheckUploadPath`

`BetaFilePolicy` is what a developer implements to write a custom `filePolicy` for the beta browser toolset (`browser_toolset_20260801`) in the Anthropic TypeScript SDK. The implementation should build on the helper `betaCheckUploadPath(path, roots)`, which takes an upload path and the upload roots. The helper is exported beside `BetaNodeFilePolicy`, the policy that the SDK ships.

```ts
import { betaCheckUploadPath } from '@anthropic-ai/sdk/helpers/beta/toolsets/node';
```